# Reading the placeholders in an Azure federation with Claude

Setting up Workload Identity Federation between an Azure managed identity and the Claude API means filling in several look-alike identifiers. This reference sorts them by where they are used.

**`<APP_ID>`** is the client ID of the Microsoft Entra app registration that represents the Claude API audience. For v2.0 tokens it takes three shapes:

- `api://<APP_ID>` is the `resource` parameter in a direct token request.
- `api://<APP_ID>/.default` is the scope for `DefaultAzureCredential`.
- `<APP_ID>` alone is the `audience` in the Anthropic federation rule. Take it verbatim from a decoded token's `aud` claim.

The direct request depends on the platform. A Python function can test `os.environ.get("IDENTITY_ENDPOINT")`. App Service, Functions and Container Apps set that variable; send a GET to its URL with `api-version=2019-08-01` and the header `X-IDENTITY-HEADER` carrying the value of `IDENTITY_HEADER`. On a VM or VM Scale Set, send the GET to `http://169.254.169.254/metadata/identity/oauth2/token` with `Metadata: true` and `api-version=2018-02-01`. Either way the token is `response.json()["access_token"]`.

A workload that already uses the Azure Identity client library should skip those calls. `DefaultAzureCredential` finds the correct endpoint on every Azure platform, including AKS with Entra Workload Identity, and its token goes to the Anthropic SDK's identity token provider option (`identity_token_provider` in Python).

**`<IDENTITY_CLIENT_ID>`** belongs to the managed identity, not the audience. Adding `client_id=<IDENTITY_CLIENT_ID>` to a direct request selects one of several user-assigned identities.

**Anthropic IDs** appear in the federation rule beside `name` and `match`: `fdis_...` in `issuer_id`, `wrkspc_...` in `workspace_id`, and `svac_...` inside `target`, written `{"type": "service_account", "service_account_id": "svac_..."}`. The example rule's other fields are literal values: `oauth_scope` is `workspace:developer` and `token_lifetime_seconds` is `600`.